A preservation of CMEK content on Claude Platform can be started by an automated safety pipeline or by a human reviewer, and both cases write a preservation event. Anthropic clarified this on July 10, 2026, in a documentation update that also listed the reason codes `csae_report` and `policy_violation_investigation` and supplied an example payload and a filter example. The events described are the `cmek_preserve` events of Access Transparency.